The Computer Toolset Quickstart from Anthropic needs an API key in the `ANTHROPIC_API_KEY` environment variable and either Python 3.10+ or Node.js 20+. It also needs an Anthropic SDK that includes the computer toolset helpers. In Python that is `anthropic` 2.0 or later, where the helpers are in `anthropic.tools.computer`. In TypeScript it is `@anthropic-ai/sdk` 1.0 or later, with the helpers at `@anthropic-ai/sdk/helpers/beta/toolsets`. The files `requirements.txt` and `package.json` pin these SDKs.

```bash
cd computer-toolset/python
python -m venv .venv && source .venv/bin/activate
pip install -r requirements.txt
```